**Refusal handling in a streaming Claude tool loop, TypeScript. What's the rule?**

Leave the loop and run none of that turn's tools. A turn whose `stop_reason` is `"refusal"` may contain a `tool_use` block that was cut off partway through its input, so its arguments cannot be trusted. With a runner from `client.beta.messages.toolRunner` and `stream: true`, test for it once the turn's final message is available:

```typescript
for await (const messageStream of runner) {
  for await (const event of messageStream) { /* print deltas */ }
  const message = await messageStream.finalMessage();
  if (message.stop_reason === "refusal") break;
}
```

This check matters especially on `@anthropic-ai/sdk` releases before 0.121.0, which run the turn's tools anyway if your code does not stop them.